**An onboarding guide that points to a retired feature**

A new executive assistant is following a setup checklist her predecessor wrote for Claude. One step names a Cowork feature she can't locate anywhere, on web or in the desktop app, and she wonders whether to ask IT for extra access.

The feature on her checklist is Dispatch, and extra access won't bring it back. Dispatch in Claude Cowork has been retired and isn't available in the unified Claude experience, where chat and Cowork share one conversation. That experience runs on Pro, Max, and Ultra plans, and on Team and Enterprise plans where **Chat and Cowork unified** is turned on.

She can remove the step from the checklist. The support article "What happened to Dispatch in Claude Cowork" (support.claude.com/en/articles/13947068) is where Anthropic explains the retirement.